Kenji is writing a small HTTP wrapper that hooks Claude workspaces up to his game studio's trace collector. He has to decide which request headers become mandatory arguments and what types they get.

The wrapper targets Add a Telemetry Destination Workspace, a beta endpoint of the Claude API that adds one workspace to the list of a telemetry destination, the target that receives spans. It accepts two headers, and both are optional: `anthropic-version` is a string, and `anthropic-beta` is an array of AnthropicBeta values. Kenji models them as an optional string and an optional list.

This request sets the version and omits `anthropic-beta`, with the API key supplied as a bearer token:

```bash
curl https://api.anthropic.com/v1/organizations/telemetry_destinations/$DESTINATION_ID/workspaces/$WORKSPACE_ID \
    -X POST \
    -H 'Content-Length: 0' \
    -H 'anthropic-version: 2026-10-21' \
    -H "Authorization: Bearer $ANTHROPIC_API_KEY"
```